Reliable calls from Claude, with execution kept on the developer's own side, is the combination offered by one category of Claude API tools. The reliability comes from a schema that Anthropic publishes and that is trained into the model, so it is the interface Claude already expects. Running the shell command or applying the file edit remains the application's job. Tools with this profile are called Anthropic-schema client tools.